Kenji, a data scientist, notices that three things stopped working on the same morning. A plugin he enabled for himself no longer runs its code, a folder he loads from the command line does nothing, and a small helper that Claude wrote for him mid-session gets rejected.

All three are Claude Code mods, meaning plugins that run code inside Claude Code, and his administrator has set `allowManagedModsOnly` in managed settings. With that option on, the built-in guard (a policy mod that Claude Code loads before any user-installed mod) refuses these kinds of mods:

- a mod in a plugin that only the user enabled
- a mod loaded with `--plugin-dir`
- a mod that Claude wrote during a session

Kenji can't change this from his own settings files, because Claude Code ignores the option there and keeps the managed value.